**Listing and removing user profiles: what comes back?**

*Anthropic Python SDK. Need to see my user profiles and get rid of a few. Return types?*

Listing is `client.user_profiles.list(**params)`. It issues GET /v1/user_profiles, and its return type is `SyncPageCursor[UserProfile]`, a page type whose items are `UserProfile` objects. Removal is `client.user_profiles.delete(user_profile_id)`, which issues DELETE /v1/user_profiles/{user_profile_id}. The delete call gives you a `DeletedUserProfile` rather than a `UserProfile`, so annotate that result with its own type.

```python
page = client.user_profiles.list(**params)              # SyncPageCursor[UserProfile]
deleted = client.user_profiles.delete(user_profile_id)  # DeletedUserProfile
```

The `params` placeholder holds any keyword arguments for the list request, while the delete method needs only the profile's ID.